**How to start a sheet in Claude Sheets and keep working on it**

Claude Sheets is the spreadsheet built into Claude, available in beta on Pro, Max, Ultra, Team, and Enterprise plans. There are two ways to begin.

*From a chat.* Ask for the sheet in any chat, for example "Make a hiring budget by team and quarter."

*From the Artifacts tab.*
1. Go to the Artifacts tab. With the new look, open "Library" and click "New" instead.
2. Select the "Sheets" tile.
3. Describe the sheet, or begin with a blank one.

For a better first draft, tell Claude the purpose of the sheet and the things you want tracked. Include any numbers you already have so that your own data is the basis of the sheet.

Once the sheet exists, you can work in it four ways:

- **Request a change.** Ask Claude something like "Highlight anything that's overdue" or "Add a column for budget remaining."
- **Ask about a range.** If you can edit the sheet, select cells, right-click, and choose "Ask Claude." A typical question is "Why is this total higher than last month?"
- **Edit by hand.** Type values, write formulas, and format data yourself. More than 250 functions are included.
- **Comment.** Leave comments on cells for teammates. To direct a comment to Claude, confirm that "Send to Claude" is checked while you write it. People from outside your organization can't comment.

Anything Claude does for you here counts toward usage limits.